**Two ways to change what a task costs**

A freelance translator wants her Claude tasks to use up less of her limit. The only idea she has had is picking a cheaper model, but she worries about losing the judgment she depends on for tricky idioms.

Claude Chat and Cowork give her two levers: the selected model and the effort setting, which controls how thoroughly Claude works before answering. They behave differently. Changing the model alters capability and cost together. Moving from Opus to Sonnet, for instance, is cheaper per token (a token is a small unit of text Claude processes) but less capable. Changing effort alters the cost while leaving the model's core capabilities in place: its judgment, reasoning ability and pattern recognition.

Since judgment is what she wants to protect, she should keep her current model and lower the effort level.